Convinced that her change is harmless, a mobile developer named Sofia keeps commenting `@claude approvals rerun` in the hope of a lower risk rating. After the third answer, she gets the same result every time. Claude Approvals, in public beta for Team and Enterprise plans, limits repeats for custom classifiers, the repository's own questions that rules name with a `repo/` prefix, such as `repo/change_risk`. After three answers on the same diff, a `repo/` classifier normally repeats its last answer.

Two things let it run again. Sofia can push a commit that changes the diff. Alternatively, if the question itself needs fixing, someone can merge a change to the classifier's definition in `def.yml` or to its prompt.